**Q: Calling Claude Fable 5.2 via Bedrock's InvokeModel with the older computer use tool. Where does the beta value go?**

It goes in the request body, inside the `anthropic_beta` array:

```json
"anthropic_beta": ["computer-use-2025-11-24"]
```

With that value, both Claude Fable 5.2 and Claude Mythos 5.2 accept the earlier `computer_20251124` tool on Amazon Bedrock. Bedrock is the only platform with this exception. Everywhere else, a request to either model that declares `computer_20251124` returns a 400 `invalid_request_error`. If the same integration will ever run off Bedrock with these models, it needs the `computer_toolset_20260801` toolset there.